Entry bundles hold all the leaves (log entries) of an organization's Access Transparency transparency log, in beta on Anthropic's Compliance API. Reading them directly yields the complete set of committed events. They matter because an inclusion proof, which shows that one event is present at its position under a signed checkpoint, speaks only for an event you were served. Such proofs do not by themselves show that the Activity Feed listed every leaf in the log.